# Design note: the controls an administrator has over the local Microsoft 365 connector

The local Microsoft 365 connector in Claude Desktop on 3P runs on the device and calls Microsoft Graph from there. Each of its controls answers a separate question.

**Where does traffic go?** Microsoft 365 data requires no egress to an Anthropic host. Sign-in and data calls go to `login.microsoftonline.com` and `graph.microsoft.com`. GCC High and DoD deployments substitute `login.microsoftonline.us` and `graph.microsoft.us`, or `dod-graph.microsoft.us` when `azureCloud` is `us-gov-dod`.

**What may the connector request?** Without a `scope` field in the `managedMcpServers` entry, it asks for the default read set. Supplying `scope` replaces that set with the delegated Graph scopes you list. Write them as a single string separated by spaces, because a `scopes` array causes the app to reject the entry.

```json
{
  "name": "Microsoft 365",
  "server": "microsoft365",
  "tenantId": "DIRECTORY_TENANT_ID",
  "clientId": "APPLICATION_CLIENT_ID",
  "scope": "User.Read Files.Read.All Sites.Read.All offline_access",
  "continuousAccessEvaluation": "enabled"
}
```

**How long do tokens last?** `continuousAccessEvaluation`, either `enabled` (the default) or `disabled`, determines Graph token lifetime and how quickly revocation works. Versions before Claude Desktop 1.49585.0 ignore it.

**Which content and tools are restricted?** The optional `sensitivityLabels` field lists Microsoft Purview sensitivity labels for the connector to block. The optional `toolPolicy` field applies per-tool approval locks, identical to those on other managed servers.

**Who holds the refresh token?** Setting the `microsoftAuthBroker` configuration key to `required` keeps it with the OS identity broker. Upgrade first: wait until all devices that receive the configuration run Claude Desktop 1.49585.0 or later, since earlier builds treat `required` as `disabled` and use only the browser. Linux lacks a broker and does not support `required`.